**Q: If I re-enable Claude in our Slack channels, do I have to rebuild all our custom instructions? Team plan.**

You don't. Turn **Respond in channels** back on from the Claude Tag **Slack** page (**Claude's access > Channels > Slack**, **General** tab), and your earlier configuration takes effect again. That covers whatever you set on the **Slack** page itself and on individual workspace and channel pages, including bundles and custom instructions.

One exception can catch you out: a workspace that was turned off on its own isn't brought back by this switch. It remains off, and so do its channels, even though the rest of your connected workspaces start responding again.